Days after the event, an engineer on a marina-berth booking assistant, written in Java, wants to know why one harbor's Claude credentials stopped renewing. The logs have rotated, and restarting the job changes nothing.

The assistant follows Anthropic's refresh sample for Linked billing in Claude Platform OAuth, a Beta Service. There, `refreshConnection()` throws `RefreshOnHoldException` when a refresh token must not be sent again, and it does so on every later call for that customer. The stored record keeps `onHold` and `holdReason`, which show why the hold was set.

| Language | Function | Error | Reason field |
| --- | --- | --- | --- |
| Python | `refresh_connection()` | `RefreshOnHoldError` | `hold_reason` |
| TypeScript | `refreshConnection()` | `RefreshOnHoldError` | `holdReason` |
| Go | `refreshConnection()` | `RefreshOnHoldError` | `HoldReason` |
| Java, PHP | `refreshConnection()` | `RefreshOnHoldException` | `holdReason` |
| C# | `Connections.RefreshConnection()` | `RefreshOnHoldException` | `HoldReason` |

In Python, the flag is `on_hold`, and the reason is `"lost"` or `"invalid_grant"`.